**Lookup guide: which Baremetrics plugin tools match which data**

The Baremetrics plugin in the Claude marketplace lets Claude read Baremetrics SaaS (software as a service) analytics in six areas: metrics, customers, subscriptions, plans, charges, and events. This guide starts from the subject of a question and points to the plugin's tools, meaning the named operations that Claude can use, for that subject.

**Is the task a change to the data?** The plugin is not the means for it, because its access to Baremetrics is read-only.

**Is the question about metrics?** Four tools apply: `get_metrics_summary`, `get_metric`, `get_metric_customers`, and `get_metric_plans`.

**Does it concern cohorts?** The tool for that is `get_cohorts`.

**Is it about customers?** The customer tools are `list_customers`, `get_customer`, and `list_customer_events`.

**Are events the subject?** The plugin has `list_events`, which is a separate tool from the customer tool `list_customer_events`.

**Does it involve subscriptions, plans, or charges?** Each of these three areas has one list tool and one get tool, and all six tools are read-only:

- For subscriptions, the pair is `list_subscriptions` and `get_subscription`.
- Plans are covered by `list_plans` and `get_plan`.
- Charges have `list_charges` and `get_charge`.

Two subjects show up in more than one group. The word "plan" occurs in the plan pair and also in the metrics tool `get_metric_plans`, and "customer" occurs in the three customer tools and also in `get_metric_customers`.